Consider an owner who opens a claude.ai chat from a Cowork session, after which the Claude Enterprise organization deletes the owner's project in the new projects experience (one ongoing conversation that Claude coordinates). When that deletion removes the Cowork session, the chat may no longer accept messages, and its continued existence is not something to count on. The operation with this side effect is Delete project in the Compliance API, whose response does not mention the chat.